"Your own OAuth client" is one of the ways Claude can identify itself to a remote MCP (Model Context Protocol) server when a custom connector uses the "OAuth" sign-in method. Choose it only if the server's documentation says it requires a client you register yourself. You enter the client ID, add the client secret if the server issued one, and register `https://claude.ai/api/mcp/auth_callback` as the redirect URL for that client.